`POST /v1/messages` is the Create a Message endpoint in the beta Messages API of the Claude API. A request to it carries a structured list of input messages, which can hold text, images or both. The requested Claude model reads that list and generates the next message in the conversation. The endpoint serves two patterns: a single query, and a multi-turn conversation that is stateless, with the prior turns supplied in the request.

```
POST /v1/messages
```